A choir association keeps a manifest of the scores and program notes it copies out of claude.ai chats. The developer fills the "expected size" column from members' original uploads and from whole HTTP bodies, and many rows disagree with the metadata.

In the Compliance API for Claude Enterprise, a file's `size_bytes` and `md5` describe the content that claude.ai stored and serves. That content can differ from the upload, so the valid comparison is with the downloaded bytes.

Artifacts, the versioned documents the assistant writes in a chat, follow their own rule. Get artifact metadata computes both values over the UTF-8 encoding of the version's text. The check therefore uses the `content` value alone, never the surrounding JSON:

```python
import hashlib

text_bytes = artifact["content"].encode("utf-8")
size = len(text_bytes)
digest = hashlib.md5(text_bytes).hexdigest()
```

Here `artifact` is the parsed artifact content response, and `size` and `digest` are compared with the metadata's `size_bytes` and `md5`.